**Which request parameter disables the speed note that gets added for Claude Sonnet 5.6? And am I paying for those tokens?**

No parameter disables it. The API adds a short note to the system prompt that tells Claude Sonnet 5.6 roughly how fast it writes, and the model receives the note even on requests with no system prompt at all.

On cost, you aren't billed for the note's text. It isn't free of every limit, however: the note counts toward the context window, and toward a task budget if you've set one. There's also a visible side effect to plan for, because Claude Sonnet 5.6 might bring up its speed in a reply or repeat the note.